**Can two plugins in the same marketplace share files without me copying them around? I was thinking symlinks, but I don't know if they survive install.**

Symlinks are the supported way: put them inside the plugin's directory. Claude Code copies an installed plugin into its cache, and the outcome for each link depends on where its target resolves. A link pointing inside the plugin's own directory stays a relative symlink and keeps working against the cached copy. A link pointing to another part of the same marketplace gets dereferenced, meaning Claude Code writes the target's content into the cache where the link was. A link pointing outside the marketplace is skipped, as a security measure. One exception: plugins installed from a local path, or from a `command` source in the default `copy` mode, keep only links within their own directory.